While designing a trust dashboard for a chemistry homework helper, a developer looks for the place where reports of suspicious conversations will show up. The product serves Claude to several tutoring companies through Amazon Bedrock, each with its own project.

With Enterprise Frontier Safeguards (EFS), which keeps retained prompts and responses in customer-controlled storage, such a report is called a Safety Case, and on Amazon Bedrock it comes only as a file. When automated review finds possible misuse, a Case file appears in the bucket under `review-cases/`, listing the flagged transcripts.

The work then falls to whoever holds the bucket, whether that is the platform or the end customer. That party should read the listed transcripts, investigate the Case, and save a response within 7 calendar days of its arrival. The dashboard can rely on S3 event notifications for `review-cases/` and `review-notices/` so that no Case goes unnoticed.